**I have a claude.ai project and a cost code. What sits between those two things and seeing the code in a Claude Enterprise usage report?**

Four steps, using project tags (beta):

1. **Look up the tag key.** This is the category, such as `cost_code`, that an organization owner created in claude.ai.
2. **Add your value if the tag key needs it.** Some tag keys take only the values on their own list, so a code like `CC-2075` has to be on that list first. Others take any valid value.
3. **Find the project's ID.**
4. **Set the tag** on the project through the Admin API.

After the last step, reports count the project's usage under that value.